**Reading or changing livestream settings for a Zoom Events session**

Changing how a Zoom Events session is configured for livestreaming takes a PATCH request to `/zoom_events/events/{eventId}/sessions/{sessionId}/livestream`, an operation named `UpdateSessionLivestreamConfiguration`. Checking the current configuration takes a GET on the same path, named `getSessionLivestreamConfiguration`. Both calls are among the 15 Sessions operations that the Zoom plugin for Claude inventories for the Zoom Events API.